# Estimating the damage from a leaked Compliance API key

How much a stolen Compliance API key exposes depends on its type, its scopes and the organizations it covers.

**Type.** A Console Admin API key (`sk-ant-admin01-...`) works with the Admin API and, in the Compliance API, only with the Activity Feed and Safety Cases. A Compliance Access Key (`sk-ant-api01-...`), available to organizations in a Claude Enterprise tenant, is the type used for chats, files, projects, sessions, users, organization metadata and organization settings.

**Scopes.** Scopes are the permissions selected when a Compliance Access Key is created. Two of them carry the heaviest consequences:

| Scope | What the holder can do |
| --- | --- |
| `read:compliance_user_data` | Read every chat, file, project and session transcript in each covered organization, including material the primary owner has not seen |
| `delete:compliance_user_data` | Delete chats, files, projects and code artifacts permanently |

**Coverage.** A new Compliance Access Key applies to one organization unless it was created at admin.claude.com. A key for the parent organization, the top of the Claude Enterprise tenant, can access every organization under it.

Consider a parent-level key with both scopes in a tenant that has six linked organizations. Whoever finds it in a repository can read user content in all six and destroy chats, files, projects and code artifacts for good.

The handling rule matches that of production database credentials. Keep Compliance Access Keys in a secrets manager, and never place them in source control or in SIEM forwarder configuration. Console Admin API keys get identical treatment, even though their Compliance API reach is narrower.